A contractor who installs meeting-room hardware for a chain of coworking spaces wants to manage, by script, the saved hardware setups that each room keeps in Zoom. He needs to see them, add new ones, edit them and clear out old ones.

In the Zoom Rooms API these are device profiles, kept under `/rooms/{roomId}/device_profiles`. The Zoom plugin for Claude (`anthropics/knowledge-work-plugins`) lists six operations, relative to `https://api.zoom.us/v2`:

```
GET    /rooms/{roomId}/device_profiles                    getRoomProfiles
POST   /rooms/{roomId}/device_profiles                    createRoomDeviceProfile
GET    /rooms/{roomId}/device_profiles/devices            getRoomDevices
GET    /rooms/{roomId}/device_profiles/{deviceProfileId}  getRoomProfile
PATCH  /rooms/{roomId}/device_profiles/{deviceProfileId}  updateDeviceProfile
DELETE /rooms/{roomId}/device_profiles/{deviceProfileId}  deleteRoomProfile
```

The first two list and create profiles, and `getRoomDevices` gets device information. The last three read, update and delete one profile by its ID. Despite its name, `deleteRoomProfile` deletes a device profile; deleting the room itself is `deleteAZoomRoom`. He checks each operation's scopes on the Zoom API Hub.